**Beginner here. Every streaming example I've seen loops over events. Can someone show a Python version for Claude Sonnet 5 that skips the loop?**

With the Anthropic Python SDK, no loop is needed. Open the stream in a `with` block and call `get_final_message()`:

```python
client = anthropic.Anthropic()

with client.messages.stream(
    max_tokens=128000,
    messages=[{"role": "user", "content": "Write a detailed analysis..."}],
    model="claude-sonnet-5",
) as stream:
    message = stream.get_final_message()

print(next(block.text for block in message.content if block.type == "text"))
```

The SDK reads the stream events itself and returns the complete `Message`, the same object that a non-streaming call gives. The final line walks through `message.content`, picks the first block whose `type` is `"text"`, and prints its text. Streaming suits this request because `max_tokens=128000` is large, and a large value should be paired with streaming or the Message Batches API.